Whether a person is working with Claude Code in an interactive session, running it with `-p`, or using it over Remote Control, they can give Claude a completion condition and have it continue across turns until the condition holds. Having all tests pass is a typical condition of this kind. Support for those three ways of working is stated in Anthropic's Claude changelog for the command that provides the looping, `/goal`.